**Q: The entity-compliance skill wants an attorney to review my filing, but I don't have one. Does it just point US users to the state bar and leave everyone else out?**

No, it covers other jurisdictions too. For non-lawyers who need an attorney, solicitor, barrister or other authorised legal professional, the entity-compliance skill in the corporate-legal plugin (anthropics/claude-for-legal) says to contact the professional regulator for a referral service. In the US that is the state bar. In England & Wales it is the SRA or the Bar Standards Board. In Scotland, Northern Ireland, Ireland, Canada or Australia it is the Law Society. Anyone elsewhere is directed to their jurisdiction's equivalent. The pointer appears in the message shown to non-lawyers before a filing is directed or confirmed.